Detection of lost reasoning on Claude models with preserved thinking (Claude Mythos 5.2 or Opus 5.5+, for instance) should not hinge on how a response looks. A thinking block is dropped or rejected when the conversation before it changed, and that change is visible in what you sent. Comparing request N with request N+1 therefore works whatever form the reply takes, and `prefix_diff.py` is the tool that does it. A client-side diff can still miss things it cannot see, such as media bytes behind a URL, or flag an edit that the API tolerates, so use the Claude API's response fields to confirm each finding.